Nobody requests a figure they don't realize can exist, so it pays to ask an AI what it could create before giving it instructions. Detailed 3D renderings, animations and interactive figures are examples of visuals that AI can produce when a scientist lacks the time or skill. A 5-minute exercise in Claude Academy's AI Fluency for Scientists (beta) practices this; it is lesson 33, "Push the visualization capabilities: ask what it can show you."